The Polar Analytics plugin, according to its Claude marketplace listing, turns Claude into a data analyst for a commerce brand. The listed topics for questions are ROAS (return on ad spend), CAC (customer acquisition cost), top-performing SKUs (stock keeping units, the identifiers of individual products), profit margins and more. Polar states that the answers are "grounded in consistent, reconciled data instead of raw API pulls."